`runner.generateToolResponse()` returns the tool results in the Claude TypeScript SDK's beta tool runner so you can check them before they reach Claude. Await it when `stop_reason` is `tool_use`. If a result exists and its `content` isn't a string, look for `tool_result` blocks with `is_error`. Throw to stop the loop, or log and continue.

```typescript
for await (const message of runner) {
  const result =
    message.stop_reason === "tool_use" ? await runner.generateToolResponse() : null;
  if (result && typeof result.content !== "string") {
    for (const block of result.content) {
      if (block.type === "tool_result" && block.is_error) {
        throw new Error(`Tool failed: ${JSON.stringify(block.content)}`);
      }
    }
  }
}
```